To save startup time, a developer at a slide-deck generation service plans one Claude Agent SDK process that works through a queue of decks from many consulting firms, changing the customer label between jobs. On a laptop, the prototype signs in with a claude.ai account.

The label is a user profile ID, the `uprof_` value that lets Anthropic tell one end customer's traffic from another's. In the Claude Agent SDK and in Claude Code, it travels as a custom header named `anthropic-user-profile-id`. A custom header covers the whole process, so one process can represent only one firm.

The plan needs two changes. The service runs a separate process for each consulting firm, with that firm's ID in the header. It also replaces the claude.ai login with a credential from the organization that created the user profile. On Amazon Bedrock, the developer contacts the account team instead.